**Q: I'd love a colored bar running down the left of the key takeaway bullets so they stand out. Why doesn't the S&P Global tear-sheet skill do that?**

The `tear-sheet` skill in the S&P Global plugin, in Anthropic's anthropics/financial-services repository, forbids left-border accents on any bullet section. Its stated reason is technical: left-border styling renders inconsistently in docx-js, the JavaScript library used to build the Word document, and it creates visual artifacts. To make signature sections stand apart, the skill relies on indentation and differences in text size instead. Synthesis and analysis bullets such as Earnings Highlights or Strategic Fit, for instance, are offset with a 360 DXA (0.25") left indent and a hanging indent.